In auto mode on Claude Code v2.1.345 and later, the sandbox's auto-allow option approves no commands, even though it removes most prompts for sandboxed Bash commands elsewhere. The option can still influence who reviews a command that reads outside your working directories: you or the auto mode classifier. That influence requires `permissions.blockReadsOutsideWorkingDirectories` to be on as well. The key for the auto-allow option is `sandbox.autoAllowBashIfSandboxed`.